Tools that you define for the Claude Messages API are executed by your own code, and the response tells you when. Each requested call is a content block that carries the tool's `name` and its `input`; you run it and send the outcome back so Claude can answer. The signal to do so is `stop_reason: "tool_use"`. One exception: under the Resumable Messages beta, a turn can span several requests, so the calls may be in earlier responses. This Python SDK snippet gathers the calls from a `response`:

```python
if response.stop_reason == "tool_use":
    calls = [
        (block.name, block.input)
        for block in response.content
        if block.type == "tool_use"
    ]
```